Verdicts that vary between runs on the same content, rejection reasons that are free-form generated prose a reviewer cannot verify line by line, and past decisions made under a prompt version nobody recorded are the problems that Anthropic's cookbook "Content policy enforcement with Claude" expects at production volume from one design. In that design, changing the policy means only editing a prompt, which leaves nothing to review, diff or roll back. The design in question is the single prompt that holds the whole policy plus the content and asks an LLM for a verdict, which the cookbook considers adequate as a prototype.